**Handling subagent results recorded by older versions**

Subagent results that earlier versions recorded may be missing fields marked optional, so TypeScript Agent SDK code that reads them should check before use. The published type gained several members at v2.1.207: the usage fields `inference_geo`, `speed` and `iterations`, plus `citations`, `toolStats.frameCount`, `worktreePath` and `worktreeBranch`. Until then `service_tier` was limited to `"standard" | "priority" | "batch"`, and it is now `string | null`. The type that went through this widening is `AgentOutput`, returned by the `Agent` tool.